**I've added a few things from the Claude marketplace before, and I like to know what I'm getting. From what I can tell, Revvity Signals AI comes with a single tool. Have I got that right?**

You have. Under its Tools heading, the Revvity Signals AI listing in the Claude marketplace shows exactly one entry: the Revvity Signals AI Connector. The listing as a whole describes connecting Claude.AI assistants to the Revvity Signals scientific intelligence platform for natural language access to the Signals electronic notebook, and the Revvity Signals AI Connector is the only tool it names.